**Using the Zoom Video SDK in a React app**

React developers working with the Zoom Video SDK have ready-made components and hooks available. `VideoPlayerComponent` and `ScreenSharePlayerComponent` come pre-built, and the hooks are `useAudioState`, `useVideoState`, `useSessionUsers` and `useSession`. In the Zoom plugin's video-sdk/web skill, the "I'm using React" path leads to the official library that supplies all six of these, published as `@zoom/videosdk-react`.